**Why an inline comment from Claude Code Action may never appear**

Two situations can keep one of Claude's inline comments off a pull request. In the first, the comment was classified at the end of the session as a test or probe rather than a real review comment, so it was filtered. In the second, the run was cancelled, timed out or crashed before the session ended, and waiting comments went unposted. Both apply to comments that Claude Code Action buffers, which happens when `mcp__github_inline_comment__create_inline_comment` is called without `confirmed: true`.